**Choosing how the Pitch plugin for Claude builds a deck**

The Claude marketplace listing for Pitch says that the plugin produces on-brand decks straight from Claude and draws on context the user has already connected. It offers two routes to a finished presentation, and the choice depends on what the user starts with.

*Starting from a description.* When the user can say in words what the deck should contain, Pitch creates whatever is described and follows the style of the user's template.

*Starting from data.* When the content already exists as data and accuracy matters most, Pitch fills in variables from that data. The listing attaches the phrase "for precise results" to this route.

The plugin's tool list has two tools named for creating a whole presentation: `create-presentation` and `create-presentation-with-variables`. The second carries the word "variables" from the data route in its name. Four more tools round out the building and editing group. Three of them name slides (`add-slide-from-template`, `compose-slide` and `delete-slide`), and one names themes (`create-theme`).

A separate group of tools retrieves material that already exists. For templates, there are `list-templates`, `get-template` and `get-template-slides-html`. For presentations, there are `get-presentation` and `get-presentation-slides`. Media has a single tool, `get-media`. The template tools are the ones whose names relate most closely to the description route, since that route takes its style from a template.